**Where in the code should the "Are you sure?" check go for a Claude desktop agent that might accept terms of service?**

Put it inside the loop over blocks, ahead of each one's execution. With Claude's `computer_toolset_20260801` toolset, one Messages API response can be a batch action: several `tool_use` blocks that your application runs in order. A batch can carry a multistep action through to completion within that single turn, for instance a `left_click` on a checkbox followed by a `left_click` on an accept button. An approval that fires only between turns could come after the deed is done. Human confirmation is a recommended precaution for decisions with meaningful real-world consequences and for tasks needing affirmative consent, including accepting cookies, completing financial transactions and agreeing to terms of service.